**Rippit: a data platform for Claude**

Rippit is a plugin listed on the Claude marketplace. It gives Claude a data platform on which to load large datasets, store them and run bulk AI analysis over them, with every row read.

The problem it addresses is one of capacity. A conversation with Claude has room for only a handful of records, because whatever Claude reads in a chat has to fit in its context window, the working space that holds the material of that conversation. Rippit's marketplace listing says that once a team has connected its business tools, uploaded files or sent data through the bulk ingest API, Claude can query millions of records in seconds. It can also run AI analysis across all the rows of a dataset rather than the few that a conversation can hold.

This works through a division of labor. The bulk analysis takes place inside Rippit and not in Claude's context window. Claude states the task one time, and Rippit then applies that task to each record. According to the listing, this arrangement is what keeps large jobs fast and affordable.

The output of a job is kept. Rippit saves results as tables, and those tables persist across sessions. Claude can come back to a saved table in a later session, so the analysis builds over time and a new chat does not have to begin from nothing.